`/ultrareview` is a Claude Code command that shows a launch dialog before a review begins. Version 2.1.283, dated September 25, 2026, changed the wording of that dialog. It was updated to tell the user that reviewing a local branch may upload uncommitted changes to tracked files.